Gardeners describe a sick plant to an advice app and get a short tip back. Its developer picked Claude Sonnet 5.5, guessed at the setting for skipping the reasoning step, and sent `"thinking": {"type": "disabled"}`. The Claude API answered with a 400 error:

```text
To turn thinking off on this model, send "thinking": {"type": "between_tools"} instead of {"type": "disabled"}. The model does not think before responding. The short updates it writes between tool calls come back as thinking blocks.
```

Claude Sonnet 5.5 can run with thinking off, but it refuses the `"disabled"` type and takes `"between_tools"` for that purpose. The developer replaces the value with `{"type": "between_tools"}` and keeps effort at `high` or lower. If the app calls tools, it should still be ready for `thinking` blocks, which carry the short updates that Claude Sonnet 5.5 writes between calls.